**So any job I describe to the Checkatrade plugin in Claude comes back with a fixed price, even an extension?**

No. The listing for the Checkatrade plugin ties fixed prices to common, straightforward jobs. For those, Claude can surface Checkatrade Express options, which are fixed-price jobs that can be booked. The listing names boiler servicing and repair, gas safety certificates (CP12), central heating maintenance, and basic plumbing or electrical work. An extension appears in the listing among the bigger projects, alongside renovations and loft conversions. For that kind of work Claude returns ranked local tradespeople with ratings and contact numbers so that you can compare them and get in touch.